**Troubleshooting questions about Skills on the Claude API**

A Skill is a folder of instructions, scripts, and resources, with a SKILL.md file at its core, that Claude loads to handle a specialized task. These questions come up when developers wire Skills into `messages.create` requests.

**My code uploads the Skill folder before every request. Is that necessary?**
No. A Skill is uploaded to the workspace once, and later requests refer to it by its ID. The upload can happen programmatically or directly on the Claude Platform.

**An older integration still sends the `skills-2025-10-02` beta header. Will it break?**
It continues to work unchanged. The header is simply not required anymore, because Skills are generally available on the Claude API. New code can use the standard call, `client.messages.create` in the Python SDK, without any beta header.

**One task needs two of our procedures. Must I merge the Skills?**
You can layer them on a single call, because `container.skills` accepts a list. In this Python argument, `report_skill` and `review_skill` are two uploaded Skills:

```python
container={
    "skills": [
        {"type": "custom", "skill_id": report_skill.id, "version": "latest"},
        {"type": "custom", "skill_id": review_skill.id, "version": "latest"},
    ]
}
```

The request must also turn on the code execution tool, which Skills require on the API.

**Will making many Skills available fill up the context?**
Skills do not load in full at startup. At first only the name and description of each Skill are in context. The agent brings in a full Skill when it decides that Skill is relevant, which keeps context lean however many are on offer.